`enabled_saffron` is the name of the memory setting in the `claude_user_settings_updated` activity, which Anthropic's Compliance API returns from `GET /v1/compliance/activities` when a user updates their personal settings. A change to `enabled_saffron` is recorded only when the setting is saved for one organization. The same condition applies to `past_chat_search_enabled`: its changes are also logged only when saved for a single organization.